GenerativeAgent, ASAPP's Claude-powered customer service product, takes instructions from the companies that use it on how to help solve customer problems. Anthropic's case study gives this as the reason alignment matters to ASAPP. It says Claude, with no model version named, makes the task easier by following instructions from business users and by engaging customers naturally with clarifying questions when GenerativeAgent needs more information.